The treasurer of a sailing club asks for a ceiling on the weekly regatta-results job, which has never had one. The volunteer developer remembers that a running session cannot be given a cap late and prepares to rebuild the whole schedule.

No rebuild is needed. In Claude Managed Agents (beta), that create-only rule covers a session's own `budget`. A deployment, the resource that fires sessions on a cron schedule, is looser: its `budget` can be added where none exists, and it can be added again after it has been cleared. The field has the same shape as on a session:

```json
"budget": {
  "type": "limit",
  "max_list_cost": { "amount": "500", "currency": "USD" }
}
```

The deployment copies this budget onto each session it fires, so every run carries its own cap on list-priced spend. `amount` is in cents, which makes this $5 per session.